A `compaction` block in a Claude Messages API conversation marks where server-side compaction (beta `compact-2026-01-12`) summarized the history. The server has already discarded the history that precedes the most recent such block. Sending that earlier history again is pure overhead, and on long runs it can push the request past the 32 MB request-body limit.